`OTEL_METRICS_INCLUDE_VERSION`, `OTEL_METRICS_INCLUDE_ENTRYPOINT`, and `OTEL_METRICS_INCLUDE_REPOSITORY` add optional attributes to Claude Code's OpenTelemetry metrics and events. They include, in order, `app.version`, `app.entrypoint`, and the `vcs.*` repository identity attributes. All three default to `false` and are switched on with `true`. The repository variable requires Claude Code v2.1.269 or later.

```bash
export OTEL_METRICS_INCLUDE_VERSION=true
export OTEL_METRICS_INCLUDE_ENTRYPOINT=true
export OTEL_METRICS_INCLUDE_REPOSITORY=true
```